**Q: My scheduled Claude Code task in Desktop used to run on its own after I clicked "Always allow" once. Now it sometimes stops and waits for me. Bug?**

It may be an intended change. In Claude Code 2.1.325 (November 13, 2026), "Always allow" in Desktop, IDE and SDK hosts was narrowed: the option to save a rule on its own was offered only in cases where saving that rule would allow the same command again. The release note warned about exactly your symptom, that a scheduled task which relied on such a rule could now wait for the user. So if the task depended on one of those rules, expect it to pause for your answer.